**The agent finished, but its last file is missing**

An agent writes a summary file as its final act, the session stops working, and an immediate check doesn't show the file. In Claude Managed Agents (beta) this can be a short delay: output from the end of the final turn may need a few seconds after the status turns `idle`. Deleting at this point would destroy the file permanently. Check the session's file list again until the expected names are there, and download them before removing the session.